Control over sync settings is what an SDK worker adds for memory stores in a self-hosted Claude Managed Agents (beta) deployment. If the defaults suit you, the `ant` CLI worker handles memory stores with them. If you need to adjust how sync works, pick the worker from the Python, TypeScript or Go SDK, where memory store sync is configurable.